**After I added `hooks` in the Enterprise Admin Console, Claude Code won't start for a few people. Did the hooks break it?**

*I figured the worst case was that the hooks would be skipped.*

Setting `hooks` changes more than that on computers that don't accept your organization's commands. When your console JSON includes `hooks`, Claude Code stops using your organization's connection on any such computer. It also won't start there unless the developer or the computer sets a provider.

Check whether the affected machines accept your organization's commands. One with no managed settings does, unless another organization's commands ran in that developer's user account in the last 30 days. It's worth checking this before you first save `hooks`.